An operations engineer at a bike-share company reads logs full of station lookups. He cannot tell which ones Claude requested itself and which came from a script it wrote, so he has been guessing from timestamps.

With Programmatic Tool Calling (PTC), where Claude writes code that calls tools in the code execution environment, each `tool_use` block has a `caller` field that answers this. In the Claude Cookbook tutorial of November 24, 2025, the type `direct` marks a direct model invocation and `code_execution_20250825` marks a programmatic one. In Python, on a response from the Claude API's beta messages API:

```python
for block in response.content:
    if isinstance(block, BetaToolUseBlock):
        caller_type = block.caller["type"]
        if caller_type == "code_execution_20250825":
            print(f"[PTC] Tool called from code execution environment: {block.name}")
        elif caller_type == "direct":
            print(f"[Direct] Tool called by model: {block.name}")
```